**`max_tokens`, `pause_turn`, `refusal` and related stops during eager streaming**

These `stop_reason` values each call for a specific response from a Claude API client whose tools set `eager_input_streaming`. None of them permits running a tool, because the input may be incomplete.

| `stop_reason` | Action |
| --- | --- |
| `max_tokens` | Retry with a higher `max_tokens` |
| `model_context_window_exceeded` | Shorten the conversation |
| `refusal` | Stop |
| `schema_enforcement_failed` | Stop |
| `pause_turn` | Continue the turn, running no tools |